Most social platforms play video at 30fps, according to the QuickDesign skill in the claude-plugins-community repository, so paying for 60fps is rarely worth it for short-form social content. The skill's advice is to keep the native 24/30fps frame rate unless a platform demands something else. Moving to 60fps doubles the price of a Topaz upscale with `topaz-video-upscale`, and the option that triggers this multiplier, `--fps60`, is reserved by the skill for cases where playback downstream really is 60fps.